**How to fill in routing and escalation, following oncall-kit's webshop example**

The `ONCALL.md` in `examples/run1-webshop` of Anthropic's anthropics/oncall-kit repository is a fictional standing policy for a made-up shop's `#checkout-oncall` channel. The run is about payments rather than CI on purpose, to show that the kit finds a team's own failure classes. Its names and limits are illustrative, but the steps it took can be followed.

1. **Map each failure class to an owner.** The example gives card-declines to @risk-eng, webhook-lag and checkout-latency to @payments-core (with CDN-config causes going to @web-platform), and anything company-blocking to @eng-escalation immediately.
2. **Settle conflicts by behavior.** In the Interview phase, the team that actually responded won: threads showed @risk-eng handling declines, though CODEOWNERS named @payments-core.
3. **Define an ack.** The example counts a reply or 👀 from a person in the incident thread and excludes bot posts.
4. **Set one escalation.** A page-severity finding unacked for 15 min escalates once, never in a loop.
5. **Write the terminal step.** If the escalation is ignored too, an `[UNACKED]`-prefixed @here goes to the channel with the rabbit-holes-eliminated list attached.
6. **Choose a fallback and state its limit.** With no pager reachable, the example @-mentions @eng-escalation in the channel, knowingly accepting business-hours-grade coverage because such mentions don't get through Do Not Disturb.
7. **Name a path for when Slack is down.** Here it is the pager's own incident notes and the bridge line in the incident-response handbook.
8. **Amend by pull request.** The example file was filled in at the Interview gate on 2026-06-02 and has been changed by PR since. Routing is one section among others such as paging policy, deploy windows, and handoff and sitreps.